**Message order with partial messages in the Claude Agent SDK**

`StreamEvent` messages and `AssistantMessage` objects interleave in a set order when partial messages are enabled in the Claude Agent SDK. For a response that contains text followed by a tool call, each block is opened, streamed, delivered whole and closed. The tool runs after `message_stop`, and a `ResultMessage` with the final result ends the sequence.

```text
StreamEvent (message_start)
StreamEvent (content_block_start) - text block
StreamEvent (content_block_delta) - text chunks...
AssistantMessage - complete text block
StreamEvent (content_block_stop)
StreamEvent (content_block_start) - tool_use block
StreamEvent (content_block_delta) - tool input chunks...
AssistantMessage - complete tool_use block
StreamEvent (content_block_stop)
StreamEvent (message_delta)
StreamEvent (message_stop)
... tool executes ...
... more streaming events for next turn ...
ResultMessage - final result
```